**Reusing an existing token on a newly created MCP tunnel (Claude Enterprise)**

*We just added a second tunnel. My connect token from the first has 300 days left, so can I paste it in? Or mint one myself?*

The existing token won't work there. Every connect token and every setup token works for exactly one tunnel, so the new tunnel needs its own.

Whether you can create it depends on your role. An Owner or Primary Owner creates both kinds of token in claude.ai and selects the lifetime: 90, 180, or 365 days for a connect token, which lets a tunnel client connect and receive requests, and 1 or 7 days for a setup token, which lets the setup component manage the tunnel's certificate authorities. Without one of those roles, ask an Owner.